**Q: `sandbox create` failed once, and now `shrink` won't run. Why? (openshell-policy quickstart)**

The order of recording causes it. In Anthropic's openshell-policy reference in claude-quickstarts, a dispatch is recorded before the OpenShell sandbox exists. If `sandbox create` then fails, the dispatch is on record but the session left no records behind it. `shrink`, the Discover-phase tool that helps turn what sessions used into a diff of a profile's `policy.yaml`, then refuses for the whole window. The architecture document lists this as an open point and says the `reverify` entry, which is written after a create, is the better sign that a session really started.